An operations analyst, Kofi, is adding a green light to a dashboard to show that an agent's shared folder is writable right now. He spotted `"mount_as": "read_write"` in the session data and plans to wire the light to it.

That field answers a different question. In a Managed Agents session response on Amazon Bedrock (beta), an `s3_mount` resource is an S3 folder mounted into the sandbox. Its `mount_as` value, `"read_write"` or `"read_only"`, is the mode the folder is mounted in each time the sandbox starts, as set when the session was created. It does not report the folder's current mode.

Kofi can show the value under a label such as "configured mode", but not as a live check. It reflects the original Create Session request, and a session's resources cannot be changed after creation. To get a different `mount_as`, he sets it when creating a new session.